It is late in the year, and a deal team lead complains that the target's latest annual figures are already several quarters old. The Financial Summary in S&P Global's IB/M&A tear sheet, part of the tear-sheet skill in anthropics/financial-services on GitHub, shows three actual fiscal years as column headers. When LTM (last twelve months) data is available, Claude is told to add an LTM column to the right of the most recent fiscal year and label it "LTM [quarter end date]", for example "LTM Q3 2025". The skill gives its reason: bankers work off LTM for valuation cross-checks, and a fiscal-year-only view can be 6+ months stale. The extra column is conditional on the LTM data being available.